**An engineering manager's questions about measuring Claude usage**

*My administrator wants organization spend in our own reporting system. What was released for that?*
The Usage and Cost API, released on August 18, 2025. It let administrators monitor their organization's usage and cost data programmatically, without reading figures off a Console page.

*Could the same script look up details about the organization itself?*
A separate addition covered that. On the same date, August 18, 2025, the Admin API gained a new endpoint for retrieving organization information.

*I care about how developers use Claude Code. Is that a different API?*
Yes. The Claude Code Analytics API launched on September 10, 2025, and gave organizations programmatic access to usage metrics for Claude Code. Those included productivity metrics, tool usage statistics, and cost data. The metrics were aggregated daily, so they described a day of activity, not a single moment.

*What if I only want to look at a chart?*
Anthropic added rate limit charts to the Usage page in the Console on September 5, 2025. They tracked two things over time: how much of the API rate limits an organization was using, and its caching rates.

*We started using longer caching in August. Did that need special setup?*
Prompt caching has a 1-hour cache duration, and from August 13, 2025, that duration no longer required a beta header. A team adopting it in mid-August could follow its caching rates in the Console once the charts arrived on September 5.

*So which fits which job?*
Organization usage and cost by script went to the Usage and Cost API, daily Claude Code metrics to the Claude Code Analytics API, and visual monitoring of rate limits and caching to the Console charts.